**A caching bug that crossed dealerships**

During code review at a company selling a car-dealership chat widget, someone notices that the API client object is cached globally. The service runs on Claude Models on Google Cloud (Anthropic managed) with one workspace per dealership in a single Google Cloud project, and the author assumed Google Cloud permissions would reject a request aimed at the wrong dealership.

They wouldn't. On this platform the workspace is named in the request's base URL, while identity and access management (IAM) roles are granted on the project and cover all of its workspaces. The service's role is therefore valid for every dealership. In a workspace-per-customer design, separation between customers rests on the application sending the correct workspace ID. The fix is in the code: build the base URL from the current dealership's workspace ID on every request.